# Questions and answers: where `localhost` requests go in srt on Windows

Anthropic Sandbox Runtime (`srt`) routes the network traffic of sandboxed commands through a filtering proxy that enforces a domain allowlist. On Windows (alpha), the path of a `localhost` request depends on whether the machine was installed with loopback closed, the default, or open.

**Where does an HTTP request to `localhost` go when loopback is closed?**
It goes to the proxy. The sandbox leaves `no_proxy`, the variable that lists hosts a client should contact without a proxy, unset. The client therefore handles `localhost` as it handles any host, and the domain allowlist makes the decision.

**What changes when loopback is open?**
The sandbox sets this variable:

```
no_proxy=localhost,127.0.0.1,::1
```

Proxy-aware clients then connect to local servers directly, and those requests bypass the filtering proxy.

**Is an upper-case form of the variable set too?**
No. It is set in lower case only, like the other proxy variables.

**Can traffic leave the machine outside the allowlist in the open mode?**
It can if a local proxy or forwarder that carries traffic off the machine is listening on loopback. Open loopback makes services on `127.0.0.0/8` and `::1` reachable over TCP and UDP regardless of who launched them or when, and the allowlist does not cover such a forwarder.

**How can someone tell which mode a machine has?**
The output of `srt-win status` gives the mode as `wfp.allow_loopback` and adds a `loopback_notice` when loopback is open. Warnings from the fence probe and from the dependency check say so as well (`WINDOWS_ALLOW_LOOPBACK_EFFECT`).